A principal investigator is preparing a submission and remembers the last round of peer review, when a referee asked how one figure had been made and the written methods turned out to describe an older version of the script.

Anthropic's Claude Science product guide addresses this final stretch of research in a stage called "Polish and publish." There, it says, results become defensible outputs, and it names three kinds. The first is figures with provenance, meaning a record of where they came from. The second is methods sections that match the code. The third is manuscripts edited in place. The first two correspond to the investigator's two troubles: Claude Science saves every version of a figure as it is revised, and it drafts the methods section from the artifact's provenance bundle.